A Datadog key created on US3 works only against the US3 host, `api.us3.datadoghq.com`, and not against the default US1 host, `api.datadoghq.com`. The same holds for every Datadog site, each of which has an API host of its own. Claude Tag offers one Datadog connector entry per site, so check the account's site before adding the connector; for a US3 account the right choice is Datadog (US3).